For interleaved thinking, the reasoning Claude does between tool calls, a developer has two ways to ask for more. One is to raise effort. The other is to add a line to the system prompt, such as this one:

```text
After each tool result, reflect on what it shows and plan your next step before you act.
```

Either approach fits a case where a model such as Claude Sonnet 5.6 moves past tool results too quickly. The extra rounds of thinking are billed, first as output and then as input for the rest of the turn.